An ongoing human bottleneck for core product development decisions came from the fact that only a few people held the answers to questions about payer rules. Those people were a small group of in-house healthcare domain experts. The company with this history was Medallion, a credentialing, licensing, and payer enrollment automation business, as Anthropic described it on September 14, 2026, in explaining where Medallion put Claude Tag, the beta product that brings Claude into Slack.